Last night a nightly import job failed without leaving a trace, and Olu, who is on call for it, spent hours finding an empty catch block. He wants written rules so that failures in the team's code are always visible.

The sample `code-standards` skill in `code-quality` lists five required practices for handling errors. `code-quality` is the made-up standard example Claude Code plugin in the plugin-structure skill of plugin-dev, in the GitHub repository anthropics/claude-plugins-official. The practices are to never swallow errors silently, always log errors with context, use specific error types, provide actionable error messages, and clean up resources in finally blocks.

The first two address Olu's incident directly, since an error that is caught must not vanish and its log entry must carry context. He can list all five under an "Error Handling" heading in his team's `SKILL.md`, as the example does.